**Key nf-core/sarek parameters compared by default**

Six key parameters are tabulated in the nf-core/sarek 3.7.1 reference of Anthropic's Bio-Research plugin. Three have no default and take a value, while three default to false and are switched on by adding the flag.

| Parameter | Default | Purpose |
|---|---|---|
| `--tools` | none | Comma-separated list of tools |
| `--genome` | none | `GRCh38`, `GRCh37` |
| `--intervals` | none | BED file for targeted regions |
| `--wes` | false | Exome mode |
| `--joint_germline` | false | Joint calling for cohorts |
| `--skip_bqsr` | false | Skip base quality recalibration |

The three flags that default to false answer different situations.

`--wes` suits whole-exome (WES) data and is the only one of the three described as requiring another parameter. It needs `--intervals`, as in:

```bash
--wes --intervals /path/to/targets.bed --tools haplotypecaller,snpeff
```

`--joint_germline` suits a cohort whose germline variants are to be called jointly. It is shown together with GATK HaplotypeCaller:

```bash
--tools haplotypecaller --joint_germline
```

`--skip_bqsr` removes a step rather than selecting a calling mode. Base quality recalibration, abbreviated BQSR, can fail, and the first check in that case is whether known sites are available for the genome. The flag is advised for non-standard references.

Among the parameters without defaults, `--tools` and `--genome` both appear in the full germline, somatic and exome commands, each of which sets `--genome GRCh38`. The `--intervals` parameter appears only in the exome command.